**Test plan for a Compliance API client library**

This plan lists the behavior that a client for Anthropic's Compliance API should show against a mock server.

**T1. Repeatable filters.** Given two activity types for the Activity Feed (`/v1/compliance/activities`), the query carries the bracketed name once per value, matching these `curl -G` arguments:

```bash
--data-urlencode "activity_types[]=claude_file_uploaded" \
--data-urlencode "activity_types[]=claude_chat_created" \
--data-urlencode "created_at.gte=2026-04-01T00:00:00Z"
```

Repeat the check for `actor_ids[]` and `organization_ids[]`.

**T2. Sign-in helper.** The helper for an organization's sign-ins and sign-outs uses a key restricted to that organization. It does not rely on `organization_ids[]`, since filtering that way excludes activities that belong to an account.

**T3. Scheme selection.**

| Resource | Client sends | Client reads | Order |
| --- | --- | --- | --- |
| Activities | `after_id` or `before_id` | `first_id`, `last_id` | Newest first |
| Chats, chat messages | `after_id` or `before_id` | `first_id`, `last_id` | Oldest first |
| Organizations, projects, project attachments, users, roles, role permissions, groups, group members | `page` | `next_page` | Endpoint-specific |
| Local and remote sessions | `page` | `next_page` | Newest first |
| Session messages | `page` | `next_page` | Oldest first by default |

Files get no pager; the client retrieves each by ID.

**T4. Retry.** Inject a 5xx, a timeout, and a network error. None of them advances the position, so the client resends the identical request with the identical cursor or page token.

**T5. Store before advancing.** Make the storage step fail. The client keeps its current cursor, and moves to the next one only after the page that it points past is stored.

**T6. Long pause.** A cursor from a successfully returned page is reused after a delay. Page tokens on the local session endpoints are excluded from this test, because they are the exception over longer pauses.